**Q: I manage a support team and I'm new to these models. Has anyone tried Claude Sonnet 5.5 on real tickets, and what happened?**

One customer quoted on Anthropic's Claude Platform page did. It fed Claude Sonnet 5.5 hundreds of real support use cases, covering both replies and escalation requests. By that customer's account, Sonnet 5.5 made fewer wrong decisions and resolved tickets faster than the Claude models it uses in production today. It put a number on the speed gain: "Tickets were processed 20% faster, getting our customers the help they need without the wait." The results come from the customer's own test, and the comparison was against its existing Claude models.